An analytics startup already runs everything on Amazon EKS. Its engineers have begun sketching a controller that would watch for agent work and create one isolated pod for each customer's data-cleaning conversation. They would prefer not to maintain it.

For Claude Managed Agents (beta), Anthropic publishes a Helm chart named `cma-sandboxes`, together with its images, that covers this job. Installed on your own Kubernetes cluster, it runs one sandbox for every session. The component that does the scheduling is the chart's dispatcher: it polls the work queue of the Managed Agents environment and assigns each session a dedicated pod.

EKS is supported, and so are Google Kubernetes Engine (GKE) and other clusters. The startup can install the chart in place of its home-made controller and map each customer conversation to a session.